**Exit code 137 on a low-memory Linux server: fixes for the Claude Code install**

Exit code 137 from the Claude Code installer on Linux usually points to the out-of-memory killer, which ends the `claude install` step when free memory runs out. Three fixes are available. You can add swap space, which uses disk as overflow memory. You can close other processes so that more memory is free. If possible, you can move to a larger instance, since Claude Code requires at least 4 GB of RAM. After any of them, run the installer again:

```bash
curl -fsSL https://claude.ai/install.sh | bash
```